A procurement agent has one tool that asks a manager to approve an invoice, which can take many minutes, and another that pays the supplier. The developer lets approval run in the background and assumes that payment will naturally come afterward.

That order isn't guaranteed. With async tools on the Messages API (Claude Opus 4.8 and newer), the approval call is answered by a `tool_result` with `status: "running"`, and Claude continues working while it runs. It can therefore call a risky tool, such as a payment or a deploy, before the approval or check has passed.

The requirement belongs in the application's own code. His payment handler should look up the approval in his system and refuse to pay until it's recorded there. Claude's reading of the approval tool's result shouldn't be what decides whether the payment goes out.